`modelOverrides` is a Claude Code setting that maps entries in the model picker to custom provider model IDs, for example Bedrock inference profile ARNs. It was added in version 2.1.73, released March 11, 2026. That version also changed the default Opus model on three providers, Bedrock, Vertex, and Microsoft Foundry, moving it from Opus 4.1 to Opus 4.6.